Newly hired into a firm's legal operations team, an analyst is asked which workspaces the firm runs on its matter platform and who belongs to each one. The platform is HighQ, and he wants to know whether Claude can help him find out. The HighQ plugin on the Claude marketplace has five tools for HighQ sites and users:

- `get_site`
- `list_sites`
- `list_sitepurposes`
- `list_site_users`
- `list_users`

The first three concern sites: getting one site, listing sites and listing site purposes. The last two concern people: `list_site_users` and `list_users`. What the analyst can retrieve has a limit, because the plugin's listing says access is read-only and always follows the user's existing HighQ permissions.